Circleback's plugin for Claude Code works by connecting to an MCP server that Circleback hosts. The connection uses OAuth authentication, which the plugin's listing in the Claude marketplace describes as secure. Meeting transcripts, emails and calendar events are the kinds of data that a user reaches from Claude Code once the plugin is connected.